A ski resort's developer is wiring up an assistant that suggests overnight snowmaking plans from weather and water data. With no tests written yet, she intends to pick whichever model sounds most serious and hard-code it.

On Claude Platform, the recommended order for most workloads starts with the latest Claude Opus model rather than Claude Fable 5.2. Her path has three steps:

1. Write evals, which are test cases scored against her requirements, and run them on the latest Claude Opus model.
2. If the plans fall short, rerun the evals on a Claude Opus model at higher effort.
3. Move to Claude Fable 5.2 (`claude-fable-5-2`) when those higher-effort results still miss the requirements.

Claude Fable 5.2 targets demanding reasoning and long-horizon agentic work, and the eval results tell her whether snowmaking plans need it.